Ahmed supports a newsroom's small developer team. His colleagues open the `/model` menu in Claude Code and don't see the model they were granted on Mantle, the Amazon Bedrock endpoint that serves Claude through the native Anthropic API shape. They have been retyping the ID on the command line each time.

The `availableModels` setting puts it in the picker. Ahmed lists the Mantle ID in the settings file, using an ID that the account has been granted:

```json
{
  "availableModels": ["opus", "sonnet", "claude-haiku-4-5", "anthropic.claude-haiku-4-5"]
}
```

Any entry that starts with `anthropic.` becomes a custom picker option, and those that match the Mantle format are routed to Mantle.

The setting has a second effect: the picker is restricted to the listed entries. Ahmed therefore includes every model that the team still wants to select, not only the Mantle one.